Before trusting a downloaded Claude Code build, Windows developer Ayesha wants to confirm who published it. She has never added Anthropic's key to her keyring and is unsure which shell to open.

The first step in verifying a Claude Code release is importing the release signing key. Importing the key, downloading the manifest (the release's signed checksum list) and verifying its signature all need a POSIX shell with `gpg` and `curl`. On Windows she runs them in Git Bash or WSL.

```bash
curl -fsSL https://downloads.claude.ai/keys/claude-code.asc | gpg --import
gpg --fingerprint security@anthropic.com
```

The second command displays the imported key's fingerprint, and the output must include this value:

```text
31DD DE24 DDFA B679 F42D  7BD2 BAA9 29FF 1A7E CACE
```

With the key confirmed, she can check a release's `manifest.json` signature, which exists for releases from `2.1.89` onward.